**Steps around Include your connectors**

**Include your connectors** is the second of four steps for sending connectors with a sign-in-with-Claude OAuth app (beta):

1. Test every connector.
2. Start publishing the app in the Claude Console and, before submitting, pick up to 10 connectors whose servers use this app's client ID. The Console submits them right after the app.
3. Make the Claude sign-in button visible to everyone once the app's status is **Active**.
4. Look at each connector's status, since app approval doesn't guarantee connector approval.